A middle school science teacher keeps running out of time before checking whether students understood anything, and she wonders where that check belongs in a planned period. The `k12-lesson-plan-creation` skill, in Anthropic's GitHub repository anthropics/k12-teacher-skills, builds classroom-ready, standards-aligned lesson plans and fixes the position. Its science reference file, `references/science.md`, makes the exit ticket the last phase of the Lesson Sequence, the part of the plan that lists the lesson's phases in order. The exit ticket is a short final item that students complete to show what they learned that day. The plan pulls it in under its own phase header with this reference:

```
from_shared:exit_ticket
```

Because it is a phase of the Lesson Sequence, the ticket comes after the investigation and discussion phases.